The sub-agent boundary, in Anthropic's Agent SDK workshop (anthropics/agent-sdk-workshop), is the line between the work that a main agent keeps and the work that it hands to a specialist sub-agent. The workshop's rule of thumb for locating it is a question to ask yourself: what would you delegate to a specialist employee, and what would you do yourself?